Someone with no MCP server yet can still test an Anthropic MCP tunnel, because a verifiable FastMCP sample server can be scaffolded to sit behind it; an existing MCP server can be wired in instead. With that upstream settled, two files get written: the proxy config `mcp-proxy.yaml` and a `docker-compose.yaml` with images pinned by digest and the cloudflared agent. Both steps are handled by `/create-docker-mcp-tunnel` in the mcp-tunnels plugin.